Mei is building an assistant for a property management office on the Claude API. Two wishes sit on her list: the assistant should email tenants about repairs, and it should write inspection summaries the way the office always has. She wonders whether one mechanism covers both.

They call for two different features. Tools connect Claude to data and actions, as in "look up this code section" or "send this email": Claude calls the tool, and something else runs. Emailing tenants is therefore a tool. A Skill, a folder built around a `SKILL.md` instruction file, teaches Claude a procedure, so the inspection format belongs in a Skill attached to her `messages.create` call. On the API, that call also needs the code execution tool turned on. The dividing line is that tools concern what Claude can do, while Skills concern how Mei wants it done.